**Same npm install, different failures on Mac and Windows**

*Two teammates installed Claude Code with npm. The Mac prints `Error: claude native binary not installed.` On Windows, PowerShell just says it can't run the file. Are these separate bugs?*

They can be one problem showing up in two ways. The npm package installs `claude` as a placeholder script, which a postinstall step later replaces with the native binary. When the binary's download or that step is skipped, the placeholder stays.

On macOS and Linux, running the placeholder prints `Error: claude native binary not installed.` On Windows, `bin/claude.exe` is that same shell-script placeholder and not a real executable. PowerShell and CMD therefore report that they can't run the file, and the error message never appears.